**Testing a mod's `tool.call` hook without running real tools**

*My Claude Code mod watches tool calls. I'd like a test that triggers the hook, but I don't want Bash commands actually executing. How do I fake them?*

Register a stand-in answer at the start of the test. In a mod test, whose function receives `$` and `on`, a `tool.call` handler replies to every tool call in Claude Code's place, so no tool runs. After that, fire calls with `$.tool.call`, and your mod's own `tool.call` hook sees them:

```typescript
on('tool.call', () => ({ result: 'ok' }))

await $.tool.call({ tool: 'Bash', command: 'ls' })
await $.tool.call({ tool: 'Read', file_path: 'README.md' })
```

Here `ls` is never executed and `README.md` is never read. Run the test with `claude plugin test` from the mod's directory.